When Anthropic has verified the identity of a plugin's developer, the Claude marketplace marks the plugin with the Verified developer tier. The label concerns who the developer is. One plugin that holds this tier comes from Automations.app and supplies skills for MCP connections; its name is MCP Connections - Automations.app.